**For a short story sent as text, Claude's citations come back as line numbers, right?**

They come back as character positions. With the Claude API citations feature, a short story or any other simple prose belongs in a plain text document. The API automatically breaks that text into sentences, and those sentences are the chunks Claude cites from. Each citation marks its passage with character indices, and the count begins at 0, so the first character of the story has index 0. The end index is exclusive, meaning it points one position past the last cited character. You don't need to prepare any splits yourself. If you want your own units, such as individual lines, use a custom content document instead, where citations refer to the blocks you provide.